**Headers on a Create User Profile request**

Create User Profile (`POST /v1/user_profiles`), the Claude API call that registers a platform's end customer, is shown in Anthropic's curl example for api.anthropic.com with three headers. `Authorization` carries the API key as a bearer token, `anthropic-version` is set to `2026-10-21`, and `Content-Type` declares a JSON body. The example includes no beta header.

```bash
-H 'Content-Type: application/json' \
-H 'anthropic-version: 2026-10-21' \
-H "Authorization: Bearer $ANTHROPIC_API_KEY"
```